**EFS is enabled per workspace, so surely the PHI ban is per workspace as well?**

The two have different scopes. You do turn on Enterprise Frontier Safeguards (EFS), in beta on Claude Platform, one workspace at a time. The restriction on protected health information (PHI) is wider. It comes from the no-PHI record, which Anthropic keeps after you confirm in the Verification Portal that an organization doesn't process PHI, and that record applies to the whole organization.

A workspace with EFS left off is still inside that organization, so putting PHI there isn't enough. Workloads with PHI have to run in a different organization that doesn't get EFS.